To find the right charity among 1.5M+ US nonprofits, a Daffy member working in Claude has three starting points: the nonprofit's name, a cause, or an EIN (Employer Identification Number) for a direct lookup. What comes back is the organization's mission, its location, its website and its profile on Daffy, a donor-advised fund. The plugin that provides this search is Daffy MCP, listed in the Claude marketplace.